**Getting SPIRE tokens to match a registered federation issuer**

Anthropic validates a JWT-SVID, the signed token a SPIRE workload presents for Claude API access, by comparing its `iss` claim with the federation issuers registered for it. If the OIDC Discovery Provider's public URL, `https://oidc-discovery.prod.example.com`, is the registered issuer, then every token has to carry that URL in `iss`. SPIRE Server fills the claim from one line in the `server` block of `server.conf`:

```text
jwt_issuer = "https://oidc-discovery.prod.example.com"
```